**System prompt edit versus system message: price per request**

A system prompt edit cost far more than a mid-conversation system message in Anthropic's October 2026 Messages API test on a cached 101,000-token conversation. The figures cover the prompt side of one request, in USD at list prices:

| Model | System prompt edit | System message |
| --- | --- | --- |
| Claude Fable 5.1 | $1.26 | $0.026 |
| Claude Opus 5.5 | $0.50 | $0.020 |
| Claude Sonnet 5.5 | $0.25 | $0.010 |

The edits were accepted in that test, but on the Claude API the same edit can get a 400 error when an earlier thinking block is sent back.